# Briefing: where OpenShell 0.1.2's documentation and behavior diverged

The openshell-policy reference implementation in Anthropic's claude-quickstarts repository keeps an ISSUES.md for NVIDIA OpenShell's maintainers to confirm and fix. Three of its entries, seen on OpenShell 0.1.2 with the docker compute driver, concern gaps between what was documented and what happened.

**Denials.** OpenShell's logging docs describe the HTTP CONNECT proxy answering a denied connection with an HTTP error (a 403) and a JSON body that a client or agent can read for the reason. In the project's test, `curl https://example.com/` from a sandbox with no allowing rule failed at once:

```
curl: (7) Failed to connect to example.com port 443
```

The supervisor logged `NET:OPEN [MED] DENIED … [reason:transparent_tcp_policy_denied]`, and the agent received no structured reason. The project asked for one of two fixes: deliver the structured answer, or document that under the docker driver's transparent mode a denial is a refused connection whose reason is available only from `policy.local` (`/v1/denials`).

**TLS keys.** The docker deployment example, `deploy/docker/gateway.toml`, left out `guest_tls_ca`, `guest_tls_cert` and `guest_tls_key`, although a TLS gateway on the docker driver would not start without them in `[openshell.gateway]`. The project wanted the example to show them and `config preflight` to report them when missing. It sets them itself in `stack/openshell/gateway.toml`.

**Docker Desktop.** Nothing documented that on macOS the supervisor containers, which use host networking, dial the gateway at `127.0.0.1:<port>` inside the Linux VM rather than on the Mac. A gateway reachable from the Mac was unreachable from the supervisors unless it also ran on the VM's host network, and the Mac then could not reach it. The project expected the docker deployment docs to cover this case.